`/doctor`, `/skill-doctor` and `--debug` each help diagnose Claude Code's skill listing, the names and descriptions of skills loaded into context. `/doctor` gives an estimate of the listing's context cost and names its biggest contributors. `/skill-doctor` helps you find skills worth turning off; it requires Claude Code v2.1.252 or later and isn't available in sessions that skip feature-flag fetching. `--debug` exposes the debug log, where Claude Code writes a warning whenever the listing exceeds its budget.